**When Claude Code won't launch on a Linux system**

A failure to launch on Linux after an update has three documented suspects. Check whether the x64 build is running under Rosetta with its cache turned on, whether `ulimit -d` is below 7 GB (some values in that range are affected), and whether the system has `vm.overcommit_memory=2`. Any of these may keep the program from starting, following the change to Linux startup needs that Claude Code 2.1.339 made on December 7, 2026.